Job seekers paste a résumé into a career app and get back a cover letter. Letters should be paragraphs, so the developer's system prompt says "Do not use markdown in your response", yet the results are still not quite letter-shaped.

With current Claude models on the Claude API, telling Claude what to do is a more effective way to steer format than telling it what not to do. The developer can replace the prohibition with a description of the result:

```text
Your response should be composed of smoothly flowing prose paragraphs.
```

A second option is an XML format indicator, which is a named tag that Claude is asked to write inside and whose name describes the format wanted:

```text
Write the prose sections of your response in <smoothly_flowing_prose_paragraphs> tags.
```

Both instructions give Claude a target to write toward, while the original line only named something to avoid.